**Q: What was the standout use case in Anthropic's customer story about DXC Technology and Claude?**

According to Anthropic's DXC customer story, the clearest example of DXC advancing AI came from workers' compensation insurance. The project centered on a single number called pre-injury average weekly earnings. That figure averages 52 weeks of a worker's gross earnings, and it determines what the injured person receives while recovering. DXC, which runs core systems for insurance carriers, brokers and third-party administrators, built a purpose-built agent on Claude to handle this calculation.